**I've seen the AWS version that passes a single ARN. Can I likewise give Claude Platform one identifier for an Azure key?**

Azure takes three values instead of one. To register an Azure Key Vault key as a customer-managed encryption key (CMEK) external key on Claude Platform, set `type` to `"azure"` and supply `vault_uri`, `key_name`, and `tenant_id`. The `tenant_id` is the tenant ID of the vault. The Admin API call in the Python SDK looks like this:

```python
client = anthropic.Anthropic()

external_key = client.organization.external_keys.create(
    display_name="<friendly-name>",
    geo="us",
    provider_config={
        "type": "azure",
        "vault_uri": "https://<your-vault-name>.vault.azure.net/",
        "key_name": "<your-key-name>",
        "tenant_id": "<your-tenant-id>",
    },
)
```

Run it with an access token that has the `org:admin` scope.